**Q: A structured-outputs call to Claude Sonnet 5.5 came back with `stop_reason: "max_tokens"`, but the JSON parses fine. I can use it, right?**

No. Count any response that stops on `"max_tokens"` as failed, valid JSON or not, and retry the request. With structured outputs (the Claude API feature that returns JSON matching your schema) at `low` and `medium` effort, Claude Sonnet 5.5 occasionally goes on thinking until it hits the limit. From `high` effort upward, that almost never happens.

Size `max_tokens` with two bounds in mind. It must cover the thinking as well as the JSON, because thinking counts toward the limit even when it isn't returned to you. It also shouldn't exceed what you are prepared to spend on a single attempt.